**Loading Claude spend into a dollar column**

A spreadsheet or database column that holds dollars needs two conversions before it can take Claude cost data. First, parse the value, because it arrives as a quoted string with six digits after the decimal point and not as a JSON number. Second, divide by 100, because the unit is cents: `"51600.000000"` becomes $516.00, and `"41280.000000"` becomes $412.80. No exchange step is needed, as `currency` is `"USD"` on every row. Both conversions apply to `amount` and `list_amount` from `GET /v1/organizations/analytics/cost` in the beta Usage and Cost Analytics API.